By default, a user editing a Google doc, sheet, or deck with Claude is asked to approve every change. Each one shows up as an approval card, and Claude holds off until the user approves it. This behavior is the "Ask before edits" mode, the default setting of the Claude for Google Workspace add-on that Anthropic announced in public beta on October 6, 2026.